**The completion executor in the Anthropic Java SDK**

The completion executor is an executor that each Anthropic Java SDK client has for asynchronous Claude API calls. It starts async requests and processes their responses. When a call completes, it also runs the callbacks that you chained onto the call's `CompletableFuture` with methods such as `thenApply`. You can replace it with your own executor through the `completionExecutor` builder method, available in the latest version of the Java SDK.